**When an email address already has a pending invitation (Claude API)**

A pending invite that already exists for an email address leads to an HTTP 400 error from the organization Invites resource of Anthropic's Claude API. The accompanying message names the existing invite. This case differs from `already_member`, which covers an address that belongs to a user in the organization. The code for the pending-invite case is `invite_already_exists`.